A sales manager at a machine shop hears that Claude is building a 3D model of a customer's bracket during quoting. She asks whether she can attach it to the quote as a courtesy.

The answer is no. In the rfq-to-quote skill of the Claude for Manufacturing plugin, published in the GitHub repository anthropics/claude-plugins-official, that model comes from step 7, the design step. Step 7 builds an internal model of the customer's part for one purpose: so the plant can estimate how long the part takes to make. The skill calls it an estimating aid and sets three limits on it. It is not the customer's design, it is never sent, and it never changes the customer's drawing. These limits hold on every geometry path, whether the model was built from a drawing, built from text, or adapted from a prior part.